**Ring 1's two `client.messages.create` calls compared**

Ring 1, the single-tool, single-turn program in the Claude Platform tutorial "Build a tool-using agent", calls `client.messages.create` twice in Python. The first call produces `response` and the second produces `followup`. Four arguments are identical in both:

```python
model="claude-opus-5-6",
max_tokens=1024,
tools=tools,
tool_choice={"type": "auto", "disable_parallel_tool_use": True},
```

`messages` is the only argument that differs. It holds one user message in the first call and three messages in the second.